A platform that notices a long-served customer missing from the newest list doesn't have to treat them as ineligible for Enterprise Frontier Safeguards (EFS). What counts is whether the customer was eligible when the platform first served them with EFS; if so, eligibility holds unless Anthropic says otherwise. Customers the platform hasn't marked yet are different, and for them the platform consults the newest version of the EFS eligibility list.